`crm-autopilot` is a skill in Anthropic's Small Business plugin whose connected path requires a CRM. In the plugin's connector map, "a CRM" is a category that any of HubSpot, Monday.com, Salesforce or Zoho CRM satisfies, and none ranks above another. Salesforce is added by the owner as a custom connector and is not in the plugin's manifest. The skill can optionally use Calendar, Notion, RingEx Chat, Trello and Zoom. When no connector is available, it falls back to a built-in spreadsheet CRM.